`com.anthropic.bedrock.backends` is the Java SDK package that holds `BedrockMantleBackend`. Passing that backend to `AnthropicOkHttpClient.builder()` yields a regular `AnthropicClient` that calls Claude in Amazon Bedrock on `bedrock-mantle`. The reply's text is read by filtering the content blocks with `ContentBlock::isText`, taking the first, and calling `block.asText().text()`.

```java
AnthropicClient client = AnthropicOkHttpClient.builder()
    .backend(BedrockMantleBackend.fromEnv())
    .build();

Message message = client.messages().create(
    MessageCreateParams.builder()
        .model("anthropic.claude-sonnet-5")
        .maxTokens(1024)
        .addUserMessage("Name three primary colors.")
        .build()
);

message.content().stream()
    .filter(ContentBlock::isText)
    .findFirst()
    .ifPresent(block -> IO.println(block.asText().text()));
```